Hannah, a data journalist, asks Claude Code to tidy her scraping scripts. Claude stops to ask her which output folder to use, and she worries that the other edits it had lined up in that reply will go ahead before she has answered.

They won't, as of Claude Code 2.1.345. That release changed what happens after Claude asks a question: other actions that it had planned in the same reply no longer run, and Claude decides again with the answer. Hannah simply replies, and her reply feeds the new decision.

The same release changed plan mode. Claude now decides whether to use the Explore and Plan agents, and it suggests plan mode only when the right approach is unclear. For a cleanup whose approach is clear, Hannah shouldn't expect that suggestion.